To add a new memory store in Claude Managed Agents for Amazon Bedrock (beta), a client sends this request:

```
POST /anthropic/v1/memory_stores
```

To see a list of memory stores, the client keeps the path and switches the method:

```
GET /anthropic/v1/memory_stores
```

These two operations of the Amazon Bedrock Memory Stores API are named Create a Memory Store and List Memory Stores, and only the HTTP method tells them apart.